**Q: How do I get a new token for an MCP tunnel through the Admin API?**

The Claude Admin API has a Rotate Tunnel Token endpoint for this: `POST /v1/organizations/tunnels/{tunnel_id}/rotate_token`. Calling it makes the tunnel's current token unusable for new connections and hands back a fresh value in the response. Connections that are already up stay up.

Be aware that the endpoint is deprecated. Its replacement is `/v1/tunnels` on the Claude API, and the Admin API version is due for removal once a migration window ends. If you are maintaining an existing integration, you can keep calling it during that window. If you are writing something new, build on `/v1/tunnels` instead.